**Q: My Zoom Rivet app uses several modules. I assume the samples run them all on one shared port, right?**

No. When the Rivet SDK skill in the partner-built Zoom plugin for Claude (GitHub repository anthropics/knowledge-work-plugins) validated the Zoom Rivet samples, it found that samples with more than one module give each module a port of its own. The skill lists unique ports per module among the lifecycle patterns it confirmed, and it carried multi-module port segregation into its own guidance. It also warns that some sample README commands suggest a single port even though module receivers may really be using `base+1` or per-module ports, so a README command is not reliable evidence of a shared port.